# Timeline of one browsing session: what each layer sees

An agent built on `claude-opus-5-6` uses the browser toolset, in beta in the Python and TypeScript SDKs. Its URL policy (`url_policy`, or `urlPolicy` in TypeScript) allows only `example.com`. The driver is the developer's code that operates the browser.

**00:01. `navigate` to `example.com`.** The policy runs and allows it. The URL in a `navigate` call is all that it ever inspects, so it isn't a network control.

**00:02. The page loads its own resources.** The policy isn't involved. Only the driver sees the requests that a page makes for itself.

**00:05. Claude reads injected text.** Since `claude-opus-5-6` picks its next step from page content, such text can try to steer it toward internal services, host files, or actions with real effects. An attacker can choose the hostnames and URLs that appear there.

**00:07. Claude clicks a link to `169.254.169.254`.** That is the link-local cloud metadata address. A click bypasses the policy, as do form submissions and redirects, which means private ranges and loopback (`localhost`, `127.0.0.1`) stay reachable too. A driver that intercepts requests can check this one with the policy's rules. Egress rules on the container, which restrict outbound traffic, can block link-local and private addresses and cover what URL checks miss. Had the target been loopback, rules enforced outside the container couldn't have blocked it.

**00:09. `navigate` with `"back"`.** The SDK skips the policy, as it does for `"forward"` and `"reload"`.

The developer writes the policy and is responsible for making it production ready. Before using anything but a throwaway browser, the developer also takes all six safety steps (URL policy, interception, egress policy, file confinement, `confirm`, isolation) and follows the Security considerations.